From Claude Code v2.1.283 onward, or v2.1.304 onward in the Claude Desktop app, two variables that disable feature-flag evaluation can remain set while you use Remote Control to continue a local session from another device. They are `DO_NOT_TRACK` and `DISABLE_TELEMETRY`. This holds only if no blocking variable (`CLAUDE_CODE_DISABLE_NONESSENTIAL_TRAFFIC` or `CLAUDE_CODE_DISABLE_FEATURE_FLAGS`) is also set and your organization doesn't require Trusted Devices. Under a Trusted Devices requirement, the variable has to be unset first.